Visitors at a trade-show kiosk type a question, and a Go web handler must reply once Claude has finished searching the exhibitor brochures. The search tool exists, but the developer is unsure where the model name and messages go and how to drive the exchange to its end.

The Go SDK's tool runner (beta) manages the back-and-forth of tool calls and results. `client.Beta.Messages.NewToolRunner` accepts two arguments: a `[]anthropic.BetaTool` slice and an `anthropic.BetaToolRunnerParams`, which wraps `BetaMessageNewParams` with the model, `MaxTokens` and messages. `RunToCompletion` then runs the loop and returns the final message and an error. Here the model is Claude Opus 5.6 (`claude-opus-5-6`) and `searchDocuments` is the brochure tool:

```go
client := anthropic.NewClient()
ctx := context.Background()

runner := client.Beta.Messages.NewToolRunner(
	[]anthropic.BetaTool{searchDocuments},
	anthropic.BetaToolRunnerParams{
		BetaMessageNewParams: anthropic.BetaMessageNewParams{
			Model:     anthropic.ModelClaudeOpus5_6,
			MaxTokens: 1024,
			Messages: []anthropic.BetaMessageParam{
				anthropic.NewBetaUserMessage(anthropic.NewBetaTextBlock(
					"Which exhibitors sell 3D printers?",
				)),
			},
		},
	},
)

finalMessage, err := runner.RunToCompletion(ctx)
if err != nil {
	log.Fatal(err)
}
fmt.Println(finalMessage)
```